**Where do country, signup date and plan tier go when I create a Claude user profile?**

**Answer:** Send them in the body of `POST /v1/user_profiles`, the Claude API request that creates a profile for one end customer of your product. This example places the country and onboarding date in `external_user_details` and the plan in `metadata`:

```json
{
  "external_user_details": {
    "entity_type": "individual",
    "country": "ES",
    "reference_id": "user-4821",
    "onboarded_at": "2026-03-15T10:00:00Z",
    "account_status": "active",
    "email_hash": "8fac453d04351152e705c17d1ce2a0f079400e2a0edf662e97d803427fd608c9"
  },
  "metadata": {
    "plan": "pro"
  }
}
```

The same object also carries an entity type, a reference ID, an account status and an email hash. All of these details are optional, so include only the ones you want to send. The response returns the profile with its `uprof_` ID, just as it would for an empty `{}` body.